**Q:** I figured the user profile API returns the same words as the Console, so I'm comparing against `"Linked"`. It never matches. Why?

**A:** The API uses different strings from the Claude Console labels. When you call `GET /v1/user_profiles/{id}` with `oauth_app_id` in Claude Platform OAuth linked billing (beta), `connection_status.type` describes the profile's connection to your app:

| API value | Console label | What it means |
| --- | --- | --- |
| `connected` | **Linked** | There is an active connection to your app |
| `disconnected` | **Unlinked** | The profile was linked, and its connections have ended |
| `not_connected` | **Not linked** | The profile was never linked to your app |

Change your comparison to `"connected"`.